Amazon Bedrock is one of three AWS options for Claude that support OpenTelemetry, the vendor-neutral standard for recording requests as traces. Together with Amazon Bedrock (bedrock-runtime) and Claude Platform on AWS, it has Messages API tracing available on all models. The three part ways over Managed Agents. Claude Platform on AWS lists it as available on all models, and the two Bedrock platforms have no entry for it.